**Q: How do I detect Claude Code's auto mode classifier charge notice from a script or an Agent SDK app?**

It depends on the output you read. With `-p`, look for the notice's text on stderr:

```text
We're changing auto mode to no longer charge for classifier requests in Claude Code. However, this session isn't eligible.
```

In `stream-json` output, the notice arrives as a `system` warning message, which Agent SDK applications can read from the message stream. It means the server's auto mode checks aren't reaching the session.

The text may be absent even when the situation hasn't changed. After you acknowledge a notice that names a gateway, Claude Code can skip the notice's text on that machine for 24 hours.